The Zoom Plugin is a partner-built Claude plugin in Anthropic's knowledge-work-plugins GitHub repository, made for planning, building and debugging Zoom integrations. Among its files is a REST API rate-limits reference, `skills/rest-api/references/rate-limits.md`. That reference explains that Zoom APIs enforce rate limits to ensure fair usage. It adds that the limits vary by endpoint category and by account type, and that all apps on a Zoom account share them.